A QA team tests its concert-ticket checkout by having Claude operate a web page and a desktop kiosk screen. Their existing harness fires every tool request in a reply concurrently, and they plan to reuse it unchanged.

That plan breaks the rules for the browser use tool and the computer use tool on Claude Platform. For most tools the API prescribes no execution order, and these two are the exception. When Claude returns several of their member tool calls in one turn, called a batch action, the harness is required to run them sequentially, in the order they appear, and stop at the first failure.

Each call that was not run still needs a `tool_result` (the answer block) with `is_error: true`, returned with the other results in the next user message. Each of the two tools defines the exact text to return for skipped calls.